Kwame's code editor plugin talks to servers over stdio. Some users have recently updated servers and others run older ones, and the plugin must work with both. He is used to deciding what to do next by looking at an HTTP status code, and here he has none.

The Model Context Protocol (MCP) specification version 2026-07-28 addresses this case. Modern servers work with per-request `_meta`, while legacy servers expect an `initialize` handshake. Since the stdio transport has no HTTP status code on each request to trigger a fallback, a client supporting both kinds SHOULD open with `server/discover`, the method that asks a server for its protocol versions, capabilities, and identity. The request acts as a backward-compatibility probe.

Kwame makes `server/discover` the plugin's first message on stdio and then follows the stdio transport's backward-compatibility rules to decide when to fall back.